The client builder's `credentials()` method lets the Anthropic Rust SDK (beta) send access tokens that your own code obtains. You pass it an async function that fetches a token. The client then caches that token and refreshes it in two cases: before the token expires, and after a 401 response. A typical use is reaching a gateway that sits behind a company's sign-in, whose address is set with the builder's `base_url()` method.